Priya writes release notes at a software firm and keeps her house style in a skill that she uploaded to her company's Claude Desktop. A week later she compared the saved files with her laptop copy and found that her curly quotes had been replaced and her Windows line endings had been converted, with no message from the app.

Her company runs Claude Desktop on third-party (3P) with skill scanning turned on, which has a model check what users save. When a skill or plugin gets a **Pass** or **Caution** result, the app changes some characters in its text files. It converts Windows line endings to Unix ones, replaces curly quotes and no-break spaces, and removes most invisible and control characters. Neither the user nor the administrator is told, and the app keeps no copy of the originals, so Priya's laptop copy is worth keeping.